**408, 409, 429 and 5xx in a helper's retry loop**

Statuses 408, 409, 429 and 5xx are the retryable ones when a helper (hand-written public code on the generated client) runs its own retry loop. The loop keeps to the client's rules, so its delays carry jitter and have a cap. Headers are handled according to what they hold: replacing a single-value header prevents it from going out twice, while a list-valued header gains entries with duplicates removed. Contributors find these requirements in the CLAUDE.md file of Anthropic's anthropic-sdk-rust repository.